When people at Cyera say "monthly active users" or "ARR," the company has shared context that spells out what they mean. That context is loaded ahead of any Snowflake query, according to VP of AI Steve Klementowski, who allowed that Cyera had not quite cracked context management in Claude Cowork yet, though he thought the approach seemed to work pretty well. The delivery mechanism is a Claude skill, which the AI security company places in each team's plugin.